# The "Build with Claude" Collection on Claude Academy

Claude Academy, at academy.claude.com, has a collection of learning material named "Build with Claude". The collection's address is academy.claude.com/collections/build-with-claude, and its scope is three subjects: Claude Code, the Claude API, and agents.

## Claude Code

The Claude Code material answers three questions. It explains what Claude Code is, it describes how Claude Code works, and it covers the core workflows for real work. Someone who has heard the product's name but does not yet know what it does can begin with the first question, while a person who wants to put it to use on actual tasks will care most about the workflows.

## The Claude API

The API material begins at the first API call. It does not assume that the learner has called the Claude API before, and it is suitable even for people whose only experience with Claude is in chat. A person who has held many conversations with Claude but has never sent it a request from a program is within the intended audience.

## Long sessions

Another topic in the collection is how to run long, hands-off sessions. "Hands-off" means that the session proceeds without a person steering each step. The stated aim has two parts: the sessions run for a long time, and the person running them can trust them.

## Matching a starting point to a learner

A newcomer to Claude Code starts with the material on what it is and how it works. A chat user who wants to build with the Claude API starts with the first API call. Anyone who wants to leave a lengthy session running looks to the topic on hands-off sessions.